Advice written for Claude 3 models can differ from what Anthropic's "Prompting best practices" page says, and in such a conflict that page takes precedence. This caution applies to one of Anthropic's hands-on learning resources, an example-filled course on prompt engineering fundamentals meant for people who learn interactively. The resource is the GitHub prompting tutorial, `anthropics/prompt-eng-interactive-tutorial`, which was written for Claude 3 models.